Hannah's agency keeps inspectors and office staff in separate directory groups, and she wants each group to end up in its own organization in Claude for Government. Everyone shares one email domain, so sorting by address can't separate them.

Provisioning rules handle this. They place people according to group membership, and a tenant administrator adds them on the Identity and access page of Claude for Government.

There is a precondition: the identity provider must first have pushed at least one group over SCIM, the protocol through which a provider creates accounts automatically. Hannah connects SCIM, which she can do from the optional Provisioning step of the tenant setup wizard, and has the provider push a group such as the inspectors. After one group has arrived, she opens Identity and access and adds her group-based rules.